**Where the resource name goes in a Foundry token count**

Someone who has a Foundry resource and wants to learn how many input tokens a Claude prompt uses puts the resource's name at the very front of the hostname, as the subdomain of `services.ai.azure.com`. The rest of the address is `/anthropic/v1/messages/count_tokens`, and the HTTP method is POST:

```
POST https://$ANTHROPIC_FOUNDRY_RESOURCE.services.ai.azure.com/anthropic/v1/messages/count_tokens
```

That address is the Microsoft Foundry form of Claude's Count tokens in a Message endpoint, also called the Token Count API.